Contacts, drive, and workspace are the three tool groups that sit alongside the meeting tools in a meeting-notes connector for Claude. The contact tools are `contacts_search` and `contacts_update`. For the drive group the names are `drive_rename`, `drive_search`, and `drive_tag`, while the workspace group consists of `workspace_list` and `workspace_set_active`. All seven are offered by the Meeting.ai connector, which links Claude to a user's Meeting.ai account.